A canceled Claude Team plan still allows one kind of addition. If the organization has fewer than five current members, it can add members up to a total of five until the end of the billing cycle. A team of three, for example, could bring in two more people during that window. All other membership changes require the organization to resubscribe to the Team plan.